Claude Code once let you limit the running time of background shell commands that a subagent started, with a cap given in milliseconds and a 60-minute default. The environment variable behind that cap was `CLAUDE_SUBAGENT_BG_SHELL_MAX_MS`. Version 2.1.260 removed it, and from that version on it has no effect, even if it still appears in a shell profile or a settings file.